**The safest way to write a case result in a TestDino manual run**

Values like `passed`, `failed`, `blocked`, `skipped`, `retest` and `untested` are canonical forms of a test case result in TestDino, and the TestDino plugin's `testdino-manual-runs` skill calls canonical values the safest choice. The display form of a result is accepted too, so this is a recommendation and not a restriction. Whichever form is used for a request like "mark TC-156 as passed in RUN-12", the field that receives it is `updates.result`.